Aiko, a computer science student, has a chatbot server running on her laptop at port 4000. Zoom's settings ask for a web address to send events to, and her laptop has none that Zoom could reach.

For local development of a Zoom Team Chat chatbot, the `build-zoom-team-chat-app` skill uses ngrok, a tool that exposes a local server at an HTTPS URL. The skill belongs to the Zoom plugin in Anthropic's `knowledge-work-plugins` repository, and its steps are two commands and one setting.

```bash
# Install ngrok
npm install -g ngrok

# Expose local server
ngrok http 4000
```

After running these, Aiko copies the resulting HTTPS URL, adds a path such as `/webhook`, and enters it as the Bot Endpoint URL in the Zoom Marketplace. The skill's example of the finished value is `https://abc123.ngrok.io/webhook`.